Porting a restaurant-ordering agent from PHP to Go, a developer translates `$client->beta->sessions` word for word and cannot find the Amazon Bedrock resource where she expects it. A Java port is next on her list.

The SDKs for Claude Managed Agents on Amazon Bedrock (beta) do not all nest the resources the same way. Go and Java insert a Bedrock level; C# and PHP leave it out.

| Language | Agents | Sessions | Memory stores |
| --- | --- | --- | --- |
| Go | `client.Beta.Bedrock.Agents` | `client.Beta.Bedrock.Sessions` | `client.Beta.Bedrock.MemoryStores` |
| Java | `client.beta().bedrock().agents()` | `client.beta().bedrock().sessions()` | `client.beta().bedrock().memoryStores()` |
| C# | `client.Beta.Agents` | `client.Beta.Sessions` | `client.Beta.MemoryStores` |
| PHP | `$client->beta->agents` | `$client->beta->sessions` | `$client->beta->memoryStores` |

Her Go port should therefore call `client.Beta.Bedrock.Sessions`, and the Java version `client.beta().bedrock().sessions()`.